**Q: Claude Code won't show my Team account as a sign-in option. How do I fix it?**

Update Claude Code from a logged-out state. These steps apply whenever the option to authenticate with your preferred Team or Enterprise account is missing:

1. Run `/logout` to log out of the active session completely.
2. Run `claude update`.
3. Restart your terminal completely, because the change takes effect only after that.
4. Run `claude` and select the correct account.

For a Team or Enterprise plan, the login method to choose is "Claude account with subscription". On an older Enterprise plan, also check that you hold a Chat + Claude Code seat or a Premium seat, since those are the seat types there that include Claude Code.